**`ant auth login` or Workload Identity Federation**

`ant auth login` and Workload Identity Federation both produce the `flagged_messages:read` token that reads Safety Case messages on Claude Platform (Safety Cases API, beta). The CLI command suits your own computer, and it makes `flagged-messages` the active profile for every client there:

```bash
ant auth login --profile flagged-messages --scope flagged_messages:read
```

Federation suits a workload. Create a federation rule with that scope in the Claude Console, match it to one exact workload identity, and make sure the rule's service account has the admin role. You need the admin role in the organization as well.